**Decision guide: placing math content in `lesson.json`**

In Anthropic's `k12-lesson-plan-creation` skill, math content is registered under keys in `shared` and pulled into documents with `from_shared`. These questions settle where it goes.

**Do students work with the visual scaffold?** The scaffold is a `data_table`, `number_line` or `fill_table` block with its own key, such as `shared.tape_diagram`, and it goes into the lesson plan next to the rationale. Add it to the student page only if it is a blank organizer, a number line to mark, or the data set that the problems analyze. A worked reference table stays teacher-side.

**Is the item practice or exit?** Each practice problem has its own key, `shared.p1`..`pN`, with `student` prompt text and optional `teacher` notes and `stimulus` blocks. `shared.exit_ticket` must be a fresh item, never a duplicate of a practice problem.

**What block should vocabulary, misconceptions and look-fors be?** Register each as the block you want rendered, because key names get no special-case rendering. Use a `table` for `shared.misconceptions` and a `list` for `shared.look_fors`.

**What answer space does a problem need?** The `id: "student_materials"` document starts from an adaptable skeleton: a warm-up with the anchor task, practice, a page break, then the exit ticket. Each practice problem is grouped like this:

```
for each problem k:
  group[ {type: from_shared, key: pk, label: "k"},
         answer_box (bare -- it sizes to the grade band;
         ruled: true when the answer is composed sentences) ]
```

Leave the `answer_box` bare and it sizes itself to the grade band. Set `ruled: true` when students will answer in composed sentences.

**Does it need a sentence support?** Only the one problem whose hard part is the writing move carries one, as plain text before its `answer_box`.